Whether a GitHub Enterprise (GHE) configuration update replaced the webhook secret is answered by a boolean in the Compliance API feed, `webhook_secret_updated`. Four similar flags exist: `github_app_private_key_updated` for the GitHub App private key, `github_app_client_secret_updated` for the GitHub App client secret, `custom_ca_certificate_updated` for the custom CA certificate, and `read_replica_hostnames_updated` for the read replica hostnames. Each may be absent or null. They are found on activities of type `ghe_configuration_updated` returned by `GET /v1/compliance/activities`.